To let the user know what can be asked next, a summary of a TRES Finance report finishes with a short note on possible follow-up questions, such as an offer to drill into one particular asset or wallet. The note comes after the findings themselves. Claude is directed to add it by the "Present findings" step of the `tres-report-analyzer` skill, which is included in the TRES Finance plugin for Claude Code.